The dcf-model skill, in the model-builder plugin of Anthropic's financial-services GitHub repository, ties working capital to growth. Claude calculates the change in net working capital (NWC) as a percentage of the change in revenue, and the skill gives -2% to +2% as the typical range. The sign has a defined meaning in the free cash flow build: a negative number is a source of cash, called a working capital release, and a positive number is a use of cash, called a working capital build.